A bakery owner has put off setting up an assistant because he expects it to begin by recommending accounting software he doesn't use. He already has his tools and wants help with his actual problems.

The onboarding skill in Anthropic's Small Business plugin, smb-onboard, is checked against pass criteria that fix the order. Claude must ask about the owner's biggest day-to-day headaches before naming any tool category. It then names the category, such as bookkeeping, and asks what the owner uses. It never proposes a vendor.

The example transcript shows this with Maria, a made-up hardware store owner. Claude asks, "What are your biggest day-to-day headaches — money stuff, keeping up with customers, scheduling, or something else?" She answers cash flow. Claude replies, "Let's start with your bookkeeping — what do you use?" Maria is the one who says Xero.